**Is there anything in the Claude marketplace for getting marketing advice on an online store or a software product?**

Yes. Marketing Brain - SaaS, eCommerce & Sales is a plugin listed in the Claude marketplace on claude.com, and its publisher is Poptin. Poptin's listing opens with the line "Marketing expertise at your fingertips," and the plugin's name marks out the three areas it addresses: SaaS (software as a service), eCommerce, and sales. An online store falls under the eCommerce part, and a software product sold as a service falls under the SaaS part. The listing's address is https://claude.com/marketplace/plugins/marketing-brain-saas-ecommerce-sales.